On a network with a forward proxy, a Claude Enterprise MCP tunnel sends only its connections to Anthropic through that proxy, which is why you need no `NO_PROXY` setting. You also shouldn't set `HTTP_PROXY`. Two components need the forward proxy's address: the setup component and the tunnel client. Both receive it, written with a leading `http://`, in `HTTPS_PROXY`.